**Paying tokens only for output**

An Agent Skill in Claude Code can include code whose text never enters the context window, so the only tokens spent are those of the result it produces. To get this behavior, the SKILL.md needs to tell Claude to run the code, not read it. The mechanism is a script kept in the skill directory, for which the agent skills open standard suggests a `scripts/` folder.